One Claude Code slash command at Marcus's accounting-software startup has grown to test, build, tag and announce a release all at once. Changing any part of it breaks another, and a second command secretly depends on its inner details.

Four command composition best practices address this. They appear in advanced-workflows.md, a reference in the command-development skill of the plugin-dev plugin (anthropics/claude-plugins-official). Single responsibility means each command does one thing well. Composable design means commands work together easily. Standard interfaces means consistent input/output formats. Loose coupling means commands don't depend on each other's internals.

Following them, Marcus breaks the large command into separate ones, each with one job. He gives them matching input and output formats so that they fit together, and he rewrites the second command so that it no longer relies on how the first works inside.